**Q: I send several images and documents per message to a Managed Agents session. When one gets skipped, how do I work out which?**

Use `event_id` and `content_index` on the error. In the beta Managed Agents API, the `session.error` types `media_download_failed_error`, `media_processing_failed_error`, `image_dimensions_too_large_error` and `file_not_found_error` all carry both fields, and both are nullable.

On `media_download_failed_error`, `event_id` is the `id` of the event whose `content` holds the block, and `content_index` is the block's zero-based position in that `content`. A `content_index` of `0` points to the first block and `2` to the third. `event_id` is null when the event is not known, and `content_index` is null when the position is not known, so check both before looking up the block.